**Questions and answers: the session tool runner and paused Managed Agents sessions**

*Do I have to write the loop that runs custom tools myself?*
Not in Python, TypeScript or Go. Custom tools in Claude Managed Agents execute in your application, and the SDKs for those three languages include a session tool runner that can carry out the calls for you.

*What does the runner take care of?*
It skips calls that were denied or closed, serves subagents, reconnects, and retries the events it sends.

*Is any SDK version fine?*
No. Move to the latest SDK before giving a runner-served tool the `auto` or `always_ask` permission policy; the same applies to tools served by the environment worker. An older SDK can run every call, including a denied one, whereas the latest holds a call marked `ask` until your code sends its `user.tool_confirmation`.

*If I write my own loop, how does it learn which calls a paused session is waiting on?*
After reconnecting, read the most recent `session.status_idle` event. Its `stop_reason.event_ids` lists the calls that need an answer. Sessions with async tools are the exception to watch, as a waiting call might be missing from that latest idle event.

*Should my loop run everything on that list?*
Check each call first. When a call's thread has terminated, or when the call already shows a result that came from somewhere other than your client, it closed before you ran it, and your loop should skip it.